After a single early crash of a fullscreen session, Claude Code v2.1.236 or later uses the classic renderer for one session and then gives fullscreen rendering, a research preview, another attempt in the session after that. No action is required for the retry. Claude Code announces this one-session fallback at startup with the message `Claude Code's fullscreen renderer didn't finish starting last time on this machine`, except when the crashed session was the relaunch from an accepted startup dialog, which produces no message.